A no-change rebuild control is a measurement used in a Claude cost-reduction search when the artifact being tuned is itself a stochastic generation, meaning it can come out differently each time it is produced. A built index or a wiki is such an artifact, while a fixed prompt is not. The control rebuilds the artifact with nothing edited and so measures build variance. It is run before any edit to the artifact is judged.